**Do I have to write my own backoff for 429s with the Anthropic Python SDK?**

For API-level errors, the Anthropic Python SDK already handles it. The client automatically retries connection errors and responses with status 408, 409, 429 or anything ≥500, waiting with exponential backoff between attempts. When the Messages API sends a `Retry-After` header on a rate-limit response, the SDK honors it. By default it makes 2 retries, and you can raise that number with the client's `max_retries` argument.

One case falls outside this mechanism. Rate limits on server tools are separate from model token limits, and exhausting them produces a `too_many_requests` tool-result error inside an HTTP 200 response, so the SDK has nothing to retry.